On three kinds of host, Claude resolves conflicts and pushes but sees neither checks nor comments: Gitea, Azure DevOps Server, and a GitLab installation under a subpath. That ongoing work in Claude Code is called a watch. Creating the pull request is your job on these servers. Commit on a branch other than the default branch, run `git push -u origin <branch>`, open the pull request on the host, and only then type `/ship`, or `/steward` if Claude has already reviewed the change.